An engineer at a language learning app models Anthropic's flagged cases with strict enums and a parser that throws on any unexpected key. One unfamiliar value would halt the whole import.

Clients of the Safety Cases API should be more tolerant than that. The API is in beta and is part of the Compliance API on Claude Platform, and Anthropic can extend what it returns. On a Safety Case, it can add fields, `policy_categories` values beyond ones like `cyber`, `enforcement_action` types, and close reasons beyond `responded`, `window_ended`, and `ended_by_anthropic`. A Safety Notice, which is a message from Anthropic, can arrive with a `kind.type` other than `response_requested`, `warning`, or `question`.

The parser should accept all of these. For example, it can tolerate unknown keys, store unfamiliar values as plain strings, and pass those records to a reviewer.